**Troubleshooting: prompt caching shows no savings with Claude on Amazon Bedrock**

*Symptom:* An application uses prompt caching, the feature that lets Claude reuse its earlier work on input text, but requests seem no quicker or less expensive than before.

*Background:* With no caching, Claude discards all the computation it performed on an input once it has returned its response. Savings appear only when a request can read stored work from the cache, so each check below looks for a reason why there was nothing to read.

**Check 1: Is the measured request the first one?**
The initial request writes to the cache. Reading happens on follow-up requests that include the same content. Test by sending two requests with shared content and examining the second.

**Check 2: How much time passed between the requests?**
The cache lives for 5 minutes, according to the Claude Academy course "Claude with Amazon Bedrock". A workflow that sends a document in the morning and resends it in the afternoon falls far outside that window. The feature works best when overlapping requests are made close together.

**Check 3: Is any content actually repeated?**
Prompt caching helps only when the same content goes to Claude repeatedly. Compare two consecutive requests. If they share no text, there is no earlier work to reuse and the feature will not help this workload. Since repeated content is extremely common in real applications, most comparisons will turn up some overlap.